An immunologist spent a week settling on a two-dimensional map of her T cells, and she worries that a trajectory pipeline will redraw it. She also wants to know where the results will end up in her data object.

The pipeline is `run_velocity_analysis` from the veloVI reference in the scvi-tools skill of Anthropic's bio-research plugin. After training, it stores latent time (pseudotime derived from RNA velocity) in `adata.obs["latent_time"]` and the velocities in `adata.layers["velocity"]`, each from 25 samples. It then builds the velocity graph for visualization:

```python
adata.obs["latent_time"] = model.get_latent_time(n_samples=25)
adata.layers["velocity"] = model.get_velocity(n_samples=25)

scv.tl.velocity_graph(adata, vkey="velocity")

if "X_umap" not in adata.obsm:
    sc.pp.neighbors(adata)
    sc.tl.umap(adata)
```

The last block answers her worry: `sc.pp.neighbors` and `sc.tl.umap` run only when `X_umap` is missing from `adata.obsm`, so the function does not recompute an existing UMAP.